**A worker duty to plan for during migration**

Polling an environment for work isn't the only job of the workers that you deploy for a self-hosted Claude Managed Agents server. They also perform a sync, and it requires preparation that follows the same steps used with self-hosted sandboxes. What the workers sync are memory stores, so include this setup if your agents use that feature.